# The Bash sandbox in Claude Code

Sandboxing isolates the Bash commands that Claude runs from your filesystem and network. Claude Code supports it on macOS, Linux and WSL2, and configures it through one settings object named `sandbox`. That object may appear in user, project, local or managed settings. It is unset by default, which leaves the sandbox off.

## The switch

`sandbox.enabled` is a Boolean whose default is `false`. Setting it to `true` makes Claude Code sandbox Bash commands. Any settings file can contain it, with limits on project and local settings. The file determines its reach: choosing a mode in the `/sandbox` panel records the key in `.claude/settings.local.json`, which covers the current project, while `~/.claude/settings.json` covers every project.

With the value `false`, Bash commands run unsandboxed by default. One exception exists on Linux and WSL2, where some filesystem limits remain in force while the environment variable `CLAUDE_CODE_SUBPROCESS_ENV_SCRUB` is set to `1`.

## The boundaries

Three sub-objects narrow or widen what a sandboxed command can touch: `filesystem`, `network` and `credentials`.

## The full set of keys

Alongside those three objects, `sandbox` accepts thirteen keys:

* `enabled`
* `failIfUnavailable`
* `autoAllowBashIfSandboxed`
* `excludedCommands`
* `allowUnsandboxedCommands`
* `enableWeakerNestedSandbox`
* `enableWeakerNetworkIsolation`
* `allowAppleEvents`
* `allowNestedUserNamespaces`
* `bwrapPath`
* `socatPath`
* `ignoreViolations`
* `ripgrep`

`failIfUnavailable` matters as a companion to `enabled`, because without it Claude Code runs commands unsandboxed when the sandbox can't start.